Anthropic's FutureHouse case study reported two concrete benefits for researchers from FutureHouse's Claude-powered agents. Literature reviews were completed in days instead of months, and drug discovery teams identified promising candidates more efficiently. The case study tied these results to the agentic design of the nonprofit's system, as opposed to a linear workflow.